**Second of four browser actions threw an exception. What do I send for three and four?**

Don't run them, but do answer them. The Claude API's browser use tool (`browser_toolset_20260801`) has a halt rule for turns with several calls, known as batch actions: stop at the first failure. The call that failed gets `is_error: true` with your own description of the error. Each call after it gets `is_error: true` and one fixed sentence, word for word:

```json
{
  "type": "tool_result",
  "tool_use_id": "toolu_01FkP8rTz6uYh2mNq4LsXw7v",
  "toolset_name": "browser",
  "is_error": true,
  "content": "Not executed: an earlier action in this turn failed."
}
```

The first action succeeded, so it keeps its normal result. Omitting the skipped calls isn't an option, because the API rejects the next request if any call goes unanswered.